**Q: Two auto mode questions for Claude Code: do its permission checks take advantage of prompt caching, and what if I change modes while a check is still in flight?**

Claude Code 2.1.221 (August 4, 2026) addressed both. On cost, it reduced prompt-cache costs for auto mode permission checks by reusing the cached conversation prefix across decisions, and it made the checks for parallel tool calls cache-efficient. On switching, it improved the case where you change permission modes while a check is pending: Claude Code reliably prompts you instead of applying the stale result, meaning the verdict from a check that began before your switch. So after a mid-check mode change, expect to be asked for the decision yourself.